# State-ordering gaps in the early reachability audit

The Claude Security plugin for Claude Code includes an attack-surface-analysis skill, and stage 2 of that skill is the early reachability audit. One of the things it maps is code that runs before the protocol state transition that should gate it. Step 4 finds such code by a comparison made for every message or input type. On one side is the earliest state at which the implementation processes the message. On the other is the earliest state at which the required ordering permits it. Any gap between the two counts as a finding.

The skill names three shapes of gap to check.

**Missing state guard.** The handler can be dispatched in states where its message is not valid, and nothing checks the state.

**Parse before state check.** A guard is present, but the message body is parsed, decompressed, or verified before the guard runs. The message is eventually rejected, yet everything the parser touches is reachable early.

**Out-of-order and repeated transitions.** Transition messages are accepted in an order the protocol forbids, or are accepted again where the required ordering permits the transition only once, which re-enters code that was supposed to run once. Repetition alone does not qualify: a repeated hello, renegotiation, or re-keying is a gap only where the protocol forbids the repetition.

All three shapes rest on a distinction between processing and rejection. A message that is rejected at dispatch, before its body is touched, is correctly gated and produces no finding. A finding requires handler or parser code that actually executes early. The second shape shows why the distinction is drawn at execution, since a rejected message can still have driven the parser first.